Devon attached a bundle of connectors and repositories to an engineering channel and wrote instructions for it. The channel spans the Engineering and Product workspaces of his company's Slack Enterprise Grid, both connected to the same Claude organization. Claude replies there but ignores his instructions, and some threads show a notice about limits.

Claude Tag handles channels shared across Grid workspaces this way. When every workspace belongs to one Claude organization and **Respond in all channels** is on, Claude replies using only the access and settings on the organization's **Slack** page, under **Claude's access > Channels**. Bundles, instructions, and memory set on a workspace or on that channel don't reach it, and no per-channel override exists.

The notice explaining these limits appears in the thread, but not on every reply. Where guest access is at its default **Restrict**, the guest check still runs first and can refuse the reply.